Sandbox specifications for `cloud` environments in Claude Managed Agents (beta) cover five properties. The operating system is Ubuntu 24.04 LTS, and the architecture is x86_64, also called amd64. Memory goes up to 8 GB and disk space up to 10 GB. Network access takes one of two modes, `unrestricted` or `limited`, and the mode is set on each environment. Self-hosted sandboxes are not described by these values.